**Q: I edited the name of my Active Linked billing app, clicked Save changes, and got a dialog. Did my edit already go through?**

Nothing is saved yet. On a live Linked billing app (Claude Platform OAuth, beta), **Save changes** in the Claude Console opens a dialog first, whether you edited the name or homepage on the **Appearance** tab or redirect URIs on the **Settings** tab. If the dialog displays **Prove your domain**, handle each domain it names one at a time: add its DNS TXT record, click **Check**, and once it reads **Proven**, click **Next domain** or **Continue**. The edit is committed when you click **Save and send**, which also sends it to Anthropic's review and limits new connections to test users until approval.